**Task budgets (beta) and the injection misread on Claude Sonnet 5.5**

Task budgets, a beta feature, add a countdown much like a token or budget countdown that a harness appends after tool results. They differ in one observed way: task budgets haven't been seen to make Claude Sonnet 5.5 misread genuine user messages as prompt injection. A harness-made countdown should be left out of interactive sessions where users can type mid-turn. Should the misread turn up while a task budget is set, try the session without one.